In a recruiting tool, a hiring manager fills in a form with a note for the agent and a description of what a finished shortlist looks like. The backend submits both at once. If the agent still has calls unanswered by the backend, the submission fails with a 400.

The note travels as a `user.message` event and the description as a `user.define_outcome` event, which defines an outcome for a Claude Managed Agents session (beta, header `managed-agents-2026-04-01`). In a session with async tools, the API rejects a request that combines these two events while the session is at `requires_action`.

Order matters here: answer the calls first, then define the outcome. The backend can hold the form's outcome until it has answered the calls. A `user.interrupt` event bundled with a message at `requires_action` is also rejected with a 400, and belongs in its own request.